The `claim-chart` skill in the litigation-legal plugin of Anthropic's claude-for-legal GitHub repository has a civil mode that charts the elements of a cause of action against the evidence. For breach of contract its baseline is 4 elements, citing the pattern instruction CACI 303: contract, performance, breach and damages. The skill gives Delaware's formulation as 3 elements (contractual obligation, breach, damages), with causation folded into breach, per *VLIW Tech., LLC v. Hewlett-Packard Co.*, 840 A.2d 606 (Del. 2003). It also says Delaware adds a "5th element", no adequate remedy at law, when the claim seeks specific performance.